**`permission_policy` on Managed Agents built-in tools**

`permission_policy` is an optional field of a built-in tool override, an entry in the `configs` array of `agent_toolset_20260401`. It controls whether calls to that tool are auto-approved or require confirmation. `{"type": "always_allow"}` approves calls automatically without user confirmation, `{"type": "always_ask"}` requires the user's confirmation before execution, and `{"type": "auto"}` has the server decide each call. It is set through the Claude API's beta Create Agent endpoint (`POST /v1/agents`, header `anthropic-beta: managed-agents-2026-04-01`).

```json
{"name": "bash", "permission_policy": {"type": "always_ask"}}
```